**deploymentMode and forceLoginOrgUUID**

Setting `deploymentMode` to `3p` in a managed profile keeps a device running Claude Desktop on 3P (a third-party provider) on that profile. It matters because on Claude Desktop 2.37337.0 or later, a user who signs in to any organization that uses the Enterprise Admin Console can move a device off its managed profile. Devices before 4.16336.0 also need `disableDeploymentModeChooser`. `forceLoginOrgUUID` allows only your organization and can be used alongside the console. In all cases, deliver the main configuration one way per device.